Spotting hallucination during a conversation with an AI is a skill that Claude Academy teaches through practical tactics, alongside an explanation of how AI researchers use the term and why the behavior may happen. Anyone after those three things should open the "How AI works" collection and look in "Capabilities and limitations" for "Why do AI models hallucinate?".